A teacher's request may fit a child standard better than the parent above it, or the reverse. For that reason the `k12-lesson-differentiation` skill, which builds tiered versions of a lesson, has Claude choose by relevance to the request between a returned standard and any of its sub-standards. The children are already in the lookup result: the Learning Commons Knowledge Graph tool `find_standard_statement` delivers them in the standard's `subStandards` array whenever the standard has them.